**Where a self-hosted server learns about its models**

A self-hosted Claude Managed Agents server ships with its own catalog of models. Operators can extend the catalog with new model IDs or adjust existing ones. Adjusting is sparse: an entry that sets only `max_tokens` for a catalog model leaves that model's other built-in values as they were. These changes can be made only in the settings file, with one entry per model ID, under `models.settings`, which has no default.